The `authClient` option of the `AnthropicVertex` constructor accepts a pre-configured `AuthClient`. It is part of `@anthropic-ai/vertex-sdk`, Anthropic's TypeScript/JavaScript library for the Claude API via Google Vertex AI, and is meant for advanced use cases, service account impersonation being one example. In this code, `authClient` is a variable holding a credential created earlier:

```js
const client = new AnthropicVertex({
  authClient,
  region: 'global',
  projectId: 'my-project-id',
});
```